**My call to list Message Batches came back with a 400. The status alone doesn't tell me much, so where should I look?**

Read `error.details.error_code` in the response body. The Claude API's List Message Batches endpoint (`GET /v1/messages/batches`) lists two values for that field, both returned with HTTP status 400:

- `claude_code_key_creator_not_member`
- `organization_on_hold`

Because the two share a status, the `error_code` value is what distinguishes one from the other, so check it in your error handling. These are not the only possible failures. Like any method in the Claude API, List Message Batches can also return the general HTTP errors, and your client should handle those as well.